A typo in a customer's identifier may produce no visible failure when Claude is called through Amazon Bedrock or Vertex AI. The request can succeed, and that success is no evidence that the value corresponds to any registered customer. Monitoring that only counts successful responses therefore can't show that end-customer attribution is working on those two platforms. The identifier at issue is the user profile ID, which begins with `uprof_` and names the profile that a request should be attributed to.